Steering a thread from a phone or from a computer is possible because the redesigned Claude projects are available on the web, in the Claude desktop app and in the Claude mobile app. On Team and Enterprise plans, where this experience is in beta, each new project is reachable from the Chat tab as well as the Code tab. Other members of the organization don't share a new project.